**Q: I've heard the math-olympiad plugin borrows from Pólya. Is that right, and which ideas does it take?**

A: That's right. The `solver_heuristics.md` file in Anthropic's math-olympiad plugin lists six core moves from Pólya's "How to Solve It". The first is to recall a related problem, meaning one with the same unknown or the same structure rather than the same problem. Its example is that covering points with lines has the same shape as covering lattice points with arithmetic progressions. The other five are to specialize, to generalize, to drop a condition, to work backwards, and to introduce an auxiliary element. An auxiliary element is something the problem doesn't mention, such as a new variable, a reflection or a well-chosen function.